**New to Claude Enterprise administration here. If a setup or connect token for our MCP tunnel gets exposed, who on our team does what, and where's the screen for it?**

Two people share the work. The first is an Owner, meaning someone with the Owner or Primary Owner role. That person opens claude.ai, goes to **Organization settings > Tunnels** (https://claude.ai/admin-settings/tunnels), and opens the affected tunnel's page. Revoking the leaked token and comparing the tunnel's **Certificates** with the expected list are Owner steps.

The second is the engineer who runs the tunnel stack. Any step of the leak response that doesn't name the Owner falls to that engineer, such as printing the certificate authority fingerprint of each install and deploying new connect tokens.